**Q: I've got three test cases for my Agent Skill and ran each once. How much should I read into the `stddev` numbers in `benchmark.json`?**

Very little at this stage. Standard deviation (`stddev`) in `benchmark.json`, the summary file for an eval iteration, is only meaningful with multiple runs per eval, and you have a single run of each.

In early iterations, with just 2-3 test cases and single runs, focus on two things instead: the raw pass counts, and the `delta`, which records the differences in `pass_rate`, `time_seconds` and `tokens` between running with the skill and without it. The statistical measures become useful as you expand the test set and run each eval multiple times.